While a thinking block is still open in a stream from Claude Sonnet 5.6 or Claude Opus 5.6, its summary has not yet been sent. The Claude API delivers it once that block is complete. This timing applies to thinking summaries, requested below for Claude Opus 5.6 through the TypeScript SDK with `display: "summarized"`.

```typescript
const stream = client.messages.stream({
  model: "claude-opus-5-6",
  max_tokens: 64000,
  thinking: { type: "adaptive", display: "summarized" },
  messages: [{ role: "user", content: "Analyze this problem" }],
});
```